**Q: I'm writing custom tools with the `@tool` decorator in the Python Claude Agent SDK. One only reads data and another deletes records. Can I label them so that difference is declared somewhere?**

Yes, with MCP tool annotations, which are metadata hints attached to a tool. Version 0.1.31 of the Python Claude Agent SDK gave the `@tool` decorator a new `annotations` parameter for them. The hints you can specify include `readOnlyHint`, `destructiveHint`, `idempotentHint` and `openWorldHint`. Your read-only tool is a match for `readOnlyHint`, and the one that deletes records is a match for `destructiveHint`.

That release also re-exported the `ToolAnnotations` type from the SDK package for convenience, so you can import it directly:

```python
from claude_agent_sdk import ToolAnnotations
```